Whether people are prompting, approving, or setting limits and/or policies generally indicates how mature a team's AI-native software development lifecycle is. A team can use that distinction to work out where it stands now and what end state it wants. Anthropic's December 17, 2026 article "The path to an AI-native SDLC" names the prompting stage Crawl, the approving stage Walk, and the stage of limits and/or policies Run.